A transport engineer based in Kampala used Claude Code to make an AI tool for appraising roads, and that project became the topic of a session at Code with Claude. The claude.com page address for the session gives its title as "How I used Claude Code to build an AI road appraisal tool." The tool that the session covers is called TARA.